An operations analyst at a bike rental company has been querying a table of repairs in Notion. He holds the ID that returns the rows, but he now wants to find the outer object that holds the table and change its icon.

What he holds is a data source, the object that owns a schema and rows. According to the Notion API reference in the notion-api skill of Anthropic's claude-tag-plugins repository, a data source's `parent` points to its container database and has this shape:

```json
{"type": "database_id", "database_id": "..."}
```

He calls `GET /data_sources/{id}` and reads `parent` to get the database's ID. With it, `PATCH /databases/{id}` updates container-level attributes such as `icon`. The same parent type is used when adding another data source to an existing database: `POST /data_sources` takes the body `{parent:{database_id}, title?, properties}`.